**Q: A colleague told me Bridgewater Associates was building a Claude-based tool aimed at its junior people. Is that right?**

Yes. As of September 28, 2023, the asset management firm Bridgewater Associates was using Claude on Amazon Bedrock to create an AI-enabled Investment Analyst Assistant, and the tool was meant to support junior members of its team. Anthropic reported this when it announced that Claude was generally available on Amazon Bedrock, the fully managed service that gives Amazon Web Services (AWS) customers access to foundation models. The tool was still to come at that date: Aaron Linsky, CTO - AI/ML at Bridgewater Associates, called it the firm's "upcoming Investment Analyst Assistant."